**Q: One payroll vendor charges a flat fee and another charges per head. We're 20 people now but hiring. Can Claude tell me when the flat fee starts to win?**

Claude can work that out from the proposals you upload. It finds and extracts the relevant data and builds a financial model that projects future costs as your business scales. What you're describing is the breakeven point, the team size at which the flat rate becomes cheaper than the per-employee model. Ask for it directly, and give a range of team sizes for a chart:

```
At what team size does the flat rate become cheaper than the per-employee model? Show me the breakeven point and create a chart showing total cost as we scale from 20 to 50 employees.
```

Naming the two vendors in the prompt makes clear which pricing models to compare.